The owner of a pottery studio sells mugs online and runs weekend classes that customers reserve through an account. He has a list of messages to write before relaunching his site: proof of payment, a note when a parcel leaves, help for someone locked out of an account, and a nudge before a class.

According to its listing in the Claude marketplace, the Transactional Email & Deliverability - Automations.app plugin drafts these kinds of email. The listing names receipts, order and shipping updates, password resets, magic links (sign-in links sent by email), verification codes, and booking reminders. For the studio, receipts and shipping updates cover the mug sales, password resets, magic links and verification codes cover account access, and booking reminders cover the classes. Drafting is part of what the plugin's 8 skills for transactional email do.